**Scenario: one summary from a folder of related lease papers, using the Claude API**

A property manager sends a firm a sublease as a PDF, several amendments as Word documents and a side letter as a text file. The firm wants a single overview.

The first job is extraction. Real submissions arrive in mixed formats, so the pipeline must convert every type it expects to receive, here all three.

Next comes the choice of method. When related documents handled at once surpass Claude's context window, the technique is meta-summarization: break the text into manageable chunks, summarize each separately, then combine the results into one summary of the whole. It is essential for text beyond the context window and for summarizing multiple related documents together. Even a lone document that fits, like Anthropic's sample sublease PDF, can benefit. The method isn't strictly necessary there, but it often picks up important details that a single pass left out.

Anthropic's Python example, which defaults to Claude Opus 5.6 (`claude-opus-5-6`), frames the combining step with this part of an f-string prompt. `chunk_summaries` is the list of partial summaries, and `details_to_extract_str` is `"\n".join(details_to_extract)`, the aspects to focus on.

```
You are looking at the chunked summaries of multiple documents that are all related.
Combine the following summaries of the document from different truthful sources into a coherent overall summary:

<chunked_summaries>
{"".join(chunk_summaries)}
</chunked_summaries>

Focus on these key aspects:
{details_to_extract_str}
```

The rest of that prompt requests the format used for single documents: bullets nested in an XML header for each topic, such as `- Sublessor: [Name]` inside `<parties involved>`, with "Not specified" for whatever isn't explicitly stated and no preamble.

Before delivery, the firm adds a disclaimer or legal notice saying the summary is AI-generated and should be reviewed by legal professionals, because mistakes could expose the firm or its client to legal liability.